**Q: My runner log in the claude-quickstarts Daytona demo says `failed to download skill`. Did I misconfigure something?**

That message is expected under the default setup of the Daytona demo in anthropics/claude-quickstarts. The skills API only accepts the environment key, and the demo deliberately keeps that key on the host running `daytona_webhook.py`, because the agent runs arbitrary bash and can read anything in its sandbox. The sandbox holds only a per-session secret, so skills are not downloaded.

The runner, `sandbox_runner.py`, logs `failed to download skill` and carries on with the session. Exporting `ALLOW_ENVIRONMENT_KEY_IN_SANDBOX=true` on the host restores skill downloads by putting the key in the sandbox, but the demo's README allows that only when every session in the environment trusts every other.